**Our org has used Claude for a long time but never turned on the Compliance API. Can support or some parameter regenerate the older activity?**

That earlier history isn't recorded for the Activity Feed. Recording starts when the Compliance API is first enabled for your organization. It is not retroactive, and activity from before that moment is not backfilled. Once recorded, an activity is retained for 6 years.

One class of event behaves differently. For an organization enrolled in Access Transparency, Access Transparency events are recorded even while the Compliance API is off. An enrolled organization can therefore find some of those events in the feed with dates earlier than first enablement.